**Claude's reserve review brief: formula issues and movements**

The brief that Claude produces in Claude Academy's reserve review example sorts its findings into formula issues to fix and real movements that only need explaining in the filing narrative, and it gives the exact cells to check. Three formula issues were flagged. Triangles!K47 held a hard-coded 0.987 development factor. Roll-forward!E22 referenced the wrong column. BF Method!D38 still used the prior 1.012 tail factor although the input had been updated to 1.015.